**Kostiantyn Vlasenko and the Claude Code Day Zero Questionnaire™**

Anthropic's series "Day zero: founder stories" profiles the builders behind startups. One of its features is the Claude Code Day Zero Questionnaire™, which puts the same "silly questions" to founders in order to learn more about the person behind the keyboard. The profile dated May 1, 2026 includes the answers of Kostiantyn Vlasenko, a Kyiv-based project manager who created Respiro, an iOS app for stress management. Vlasenko built Respiro with Claude Code without programming experience and was a winner of the Claude Opus 4.6 Hackathon.

One question asked what he would have done differently if he could go back in time, and why. Vlasenko's regret concerned a lesson that he learned late. "I wish I had realized earlier that building a product is actually the easy part. Communicating its value is much harder!" he answered. He held that making something high-quality had become surprisingly easy, especially with tools like Claude. The real challenge, as he described it, was getting people to understand why a product matters and why they should care about it. This was Vlasenko's own assessment as a founder.

Another question asked what a book about his startup journey would be called if someone wrote one. His reply was a three-word title: "Autonomous by Design". He gave no further explanation of it in the questionnaire.